Three developers join Fatima's mobile games studio on Monday. The last new hire spent days unable to run the project and did not know whom to approach about build failures. Fatima wants a written guide ready before they arrive.

The `documentation` skill in Anthropic's Engineering plugin outlines an onboarding guide with four parts. Environment setup gets a newcomer's machine working. Key systems and how they connect gives the overall map. Common tasks with walkthroughs takes the reader through routine work. Who to ask for what points to the right colleague for each subject. The previous hire's two complaints map to the first and last of these, so Fatima can see where the gaps were. The words "onboarding guide" are among the phrases that trigger the skill, so she can use them in her request.